# Metadata for Claude-generated files in the Compliance API

During a chat, the assistant can create files through tool use. The Claude Compliance API calls these generated files, and it describes each one through the endpoint named "Get Claude-generated file metadata":

```
GET /v1/compliance/apps/chats/generated-files/{claude_gen_file_id}
```

What comes back is a description of the file. The file's contents are not part of the response. A caller who wants the bytes uses the sibling `/content` endpoint, so describing a generated file and downloading it are two separate requests.

A successful (200) response is a JSON object with seven fields:

| Field | Type |
|---|---|
| `id` | string |
| `claude_chat_id` | string or null |
| `created_at` | string or null |
| `filename` | string |
| `md5` | string or null |
| `mime_type` | string or null |
| `size_bytes` | number or null |

Only two of the seven are always strings, and those two name the file in different ways. The `id` field holds the opaque identifier of the generated file, a value such as `claude_gen_file_abc123`. The `filename` field holds the file's display name. A program that lists generated files can count on having both values in every metadata response.

The remaining five fields, `claude_chat_id`, `created_at`, `md5`, `mime_type` and `size_bytes`, may each be null. Code that reads the response needs a path for a missing chat, timestamp, hash, MIME type or size.